**SEP-2567 on resumption and subagent sessions**

SEP-2567, a Model Context Protocol (MCP) proposal created 2026-03-11, recorded two gaps in how clients handled sessions at that time. First, almost no clients resumed a prior session after a disconnect or a restart. Second, no convention existed for subagents, the helper agents that an orchestrator spawns: a subagent might share its parent's session or might receive one of its own. Both gaps formed part of the proposal's case that session lifetime was undefined.